Couples paste their venue agreement into a wedding-planning app, ask Claude a few things about it during one session and then leave. The developer wants a tidy life cycle for that PDF.

The Files API workflow in the Python SDK (0.124.0 or later, no beta header) has three stages: upload once, reference the ID in each Messages API request, and delete at the end.

```python
uploaded = client.files.upload(
    file=("contract.pdf", open("contract.pdf", "rb"), "application/pdf"),
)

response = client.messages.create(
    model="claude-opus-5-6",
    max_tokens=16000,
    messages=[{
        "role": "user",
        "content": [
            {"type": "text", "text": "How large is the deposit?"},
            {"type": "document", "source": {"type": "file", "file_id": uploaded.id}}
        ]
    }],
)

client.files.delete(uploaded.id)
```

The middle stage repeats for every question. The last one matters because files persist until deleted or until an optional expiry, and an organization has 1 TB of storage in total. Amazon Bedrock and Google Vertex AI do not support the Files API.